The lead engineer of a recipe app is setting up a separate space for a new photo-to-ingredients feature. He wants to see the storage and image processing location before any traffic flows, and wonders which API request parameter chooses it.

On Claude Platform that location is the workspace geo, which covers data at rest and endpoint processing such as image transcoding. It is set by creating a new workspace in the Claude Console:

1. Open `platform.claude.com/settings/workspaces`.
2. Click **Create workspace**, which opens `platform.claude.com/settings/workspaces/new`.
3. Type a name for the workspace.
4. Confirm the value shown in the **Workspace geo** field.
5. Click **Create workspace**.

The value can't be altered once the workspace exists. At present the only workspace geo offered is `"us"`, so that is the value he will confirm.